Warp lets teams build what it calls software factories. As its Claude Marketplace listing describes it, a team does this by orchestrating specialized agents to automate engineering workflows. The listing gives the range of that work as running "from issue triage and implementation to code review and verification", so the agents cover stages from sorting incoming issues to checking the resulting code.